Meera maintains the infrastructure repository at a logistics startup. A colleague hands her a configuration pinned to the lowest version number she has seen for a provider, and she wants to know whether it came from some earlier private build or from the first version the public could use.

It came from the first public one. Version 0.1.0 of the Anthropic Terraform provider, dated 2026-12-03, was its initial public beta release. The provider manages an Anthropic organization and Claude Managed Agents resources as code, and `terraform init` installs it from the Terraform Registry for any configuration that uses its source address:

```hcl
source = "anthropics/anthropic"
```

Anthropic's README for the provider describes it as beta pre-release software and warns that breaking changes may require updates to a configuration. Meera should expect some edits when she moves past 0.1.0.